Uniform `404` responses, no matter which Claude Tag API endpoint you try, point away from any single resource. Either the API hasn't been enabled for the calling organization, or the request didn't opt in to the beta. Only Claude Enterprise organizations can use this API, so check that yours is one. To opt in, include this header:

```text
anthropic-beta: experimental-claude-tag-2026-10-21
```